**How Claude Tag answers questions about a deal**

Information about a deal usually sits in two places. The CRM (the customer relationship management system) holds the formal record, and the team's channel holds what people have said about the account while working on it. Claude Tag, which a team adds to a channel as @Claude, can draw on both once the CRM is connected to that channel. A team that asks for a deal's status in its own channel receives an answer assembled from the CRM record and from the team's conversation about the account there.

Two properties of that answer affect how a team uses it. The first is placement: Claude Tag replies in the thread, so everyone on the account reads the same answer. The second is attribution: the reply says which part came from the CRM record and which part came from the conversation. A reader can therefore tell a logged fact from something a colleague said in the channel.

The answer can also be corrected. Suppose it gives the wrong role for a person named Jordan. A teammate corrects the role in the thread, and Claude Tag revises its answer. Revising the answer and remembering the correction are separate steps. When the same mistake could happen again, someone should ask Claude to remember the correction for the channel. That request uses channel memory, the feature that lets Claude Tag keep such a correction for the channel.